**Q: I've always assumed GTK is the faster option and Qt is much harder to learn. Does that hold for Zoom Video SDK apps on Linux?**

Not according to the Video SDK Linux guide in the partner-built Zoom plugin for Claude. On performance, the guide rates Qt "Slightly better" and GTK "Good", so the edge goes to Qt, though it is a small one. On modern C++, Qt gets "Better support" and GTK gets "Good support".

The learning curve doesn't separate them: the guide lists both Qt and GTK as "Moderate". These are the guide's own qualitative ratings for the two GUI frameworks.